**Grab and the problem of merchant support at scale**

Grab is described in Anthropic's Claude Platform customer case study as Southeast Asia's leading super-app. According to the study, it serves over 44 million monthly transacting users across three lines of business: mobility, deliveries, and financial services. Grab also works with millions of merchant partners. They range from small merchants to large retail chains, are spread over multiple countries, and each has its own needs.

Growth made supporting this network difficult. Chris Collard, Product Manager at Grab, explained: "One of our challenges stems from our rapid growth and extensive merchant network across Southeast Asia. We identified a crucial need: providing consistent, high-quality support to our merchant partners at scale."

The case study says traditional support models could not serve such a varied merchant base efficiently while keeping the advice personalized. Small merchants needed different help than established ones, yet both deserved assistance of equal quality. Grab's challenge was therefore to democratize enterprise-level account management, which meant making high-quality business recommendations available to every merchant partner. That goal had three conditions:

- It had to hold regardless of the merchant's size.
- It had to hold at any time of day.
- It had to hold across the region's diverse markets and languages.

Grab's response was the Merchant AI Assistant, which is powered by Claude. Through it, businesses and everyday entrepreneurs get the kind of expert guidance that was traditionally available only to large enterprises.